A developer migrating a large monorepo wants Claude to plan one job per package without launching them all at once. Their single limit either cuts the plan short or overloads the laptop.

The orchestration-mode example for the Claude API (Python SDK, `claude-opus-5-6`) separates two application constants. `MAX_TOTAL_SUBTASKS` caps how many subtasks one call to the application-defined Workflow tool may queue. `MAX_CONCURRENT`, set to 10, caps how many subagents run simultaneously. The handler `run_workflow` keeps only the first subtasks up to the total cap and discloses the remainder:

```python
subtasks = all_subtasks[:MAX_TOTAL_SUBTASKS]
dropped = len(all_subtasks) - len(subtasks)
# ... run subagents and build `joined`, the combined report ...
if dropped > 0:
    joined = (
        f"(note: {dropped} subtasks beyond MAX_TOTAL_SUBTASKS={MAX_TOTAL_SUBTASKS} were not "
        "run; rerun them in a follow-up Workflow call)\n\n" + joined
    )
```

The note sits at the top of the tool result, so the model can resubmit the skipped work in another call.